Half a day was blocked out at a grocery price comparison startup for a new module to page through records of Anthropic employees viewing content and to slice them by month. The team's existing client for the Compliance API Activity Feed already does both jobs. Access Transparency, offered to eligible customers, writes these human views to that same feed as `anthropic_access` activities, and they follow its ordinary rules. Responses use the usual envelope of `has_more`, `first_id` and `last_id`, and pagination works exactly as it does for other activities. A month is selected with the shared date-range filters `created_at.gte` and `created_at.lt`. What differs is the content of each record: besides the standard Activity fields, an `anthropic_access` activity carries access-specific ones such as `reason_code` and `accessor_department`. The developer adds `activity_types[]=anthropic_access` to the query and reuses the loop.